A developer testing a hotel's guest-feedback digest has been writing a JSON file for every one-line prompt, posting it with `curl` and digging through the reply for the text. She wants two short commands instead.

With the Anthropic CLI and an existing Claude Managed Agents session whose ID is in `$SID`, the event can be written inline with `--event`:

```sh
ant beta:sessions:events send --session-id "$SID" \
  --event '{type: user.message, content: [{type: text, text: "Summarize X"}]}'
ant beta:sessions:events list --session-id "$SID" --transform 'content.0.text' -r --format json
```

The first command sends a `user.message`. The second lists the session's events, and `--transform` applies the GJSON path `content.0.text` to pull out their text. Watching live is a separate matter: `ant beta:sessions:events stream` delivers only events emitted after it opens, so she must open it before the send.